An application with its own retry logic may want the Anthropic Ruby SDK to stop repeating failed Claude API requests. Turning retries off for every request is done when the client is built, by lowering the count from its default of 2 to 0 with the `max_retries` option:

```ruby
anthropic = Anthropic::Client.new(
  max_retries: 0 # default is 2
)
```

For one call only, pass the option inside `request_options`, as in `request_options: {max_retries: 5}` on `anthropic.messages.create`.